**The memory toolset on a Bedrock agent**

The Anthropic Terraform provider, installed from the source address `anthropics/anthropic`, is in public beta and manages an Anthropic organization and Claude Managed Agents resources as code. One of its data sources, `anthropic_beta_bedrock_agent`, reads a Managed Agents agent that runs on Amazon Bedrock. Among the tool configurations it returns is a memory toolset, found at `tools.memory_toolset_20261030`.

That toolset has two attributes, and both are read-only. The first, `configs`, is an Attributes List. The second, `default_config`, is a single set of Attributes.

`configs` reflects what the request sent. Its entries appear in the same order as in the request, and when the request sent no entries the list is empty. `default_config` holds the resolved default configuration for agent tools. It contains two read-only attributes: a Boolean called `enabled`, and `permission_policy`, which is the permission policy for tool execution.

A `permission_policy` appears in two places in the memory toolset, once inside each entry of `configs` and once inside `default_config`. Its shape is identical in both places. Three read-only nested attributes make it up: `always_allow`, `always_ask` and `auto`. The schema documents no fields within any of these three.

Because the provider is beta pre-release software, Anthropic warns that continued development may bring breaking changes that require updates to a configuration.